Tools, external services, and other agents are three resources that goal-driven software can be given so that it can finish its task. Software of this kind, which runs a large language model in a real-time loop and performs actions toward a defined objective, is known as an AI agent. Anthropic's coding tool Claude Code belongs to this category, and working as an agent is what chiefly distinguishes it from Claude.ai.